A campaign coordinator for a concert venue has a cleanup list after a festival ends. Old customer flows need putting away, one message should be called off, and a fan's phone needs looking into. She checks which tools her AI client would have for housekeeping like this.

Pushwoosh ManyMoney, the Claude marketplace plugin that connects an AI client to a Pushwoosh project, lists tools for archiving, cancelling and checking:

- `archive_journey`
- `archive_journey_v2`
- `cancel_message`
- `check_device`

Two of them archive journeys, one cancels a message and one checks a device. The plugin also offers `compile_filter`. Since Pushwoosh ManyMoney is driven by natural-language prompts, she describes each chore in her chat, and the listing says the actions run under her own Pushwoosh permissions.